**Upper bound on the date for Claude Academy enrollments? Tried just adding `updated_at[lt]` to the default request.**

You have the right filter, but it can't be used with the default sort. `updated_at[lte]` and `updated_at[lt]` set a time to read to on the Admin API's `GET /v1/organizations/academy/enrollments`. Every `updated_at` filter needs `order_by=updated_at`, and a request that leaves `order_by` out sorts by `created_at`. Set the sort field explicitly, and include a time zone in the time:

```
GET /v1/organizations/academy/enrollments?order_by=updated_at&updated_at[lt]=2026-10-08T18:04:10Z
```

The same two requirements apply to `updated_at[gte]` and `updated_at[gt]`, which set a time to read from, if you later add a lower bound.